To have Claude Code run on your organization's Team or Enterprise subscription, you approve the link on an OAuth prompt by picking the plan and clicking "Authorize". Reaching that prompt takes two actions. First, type `claude` in a terminal window to open a session. Second, when setup or first use asks for a login method, choose the option labeled "Claude account with subscription".